**We need some tools installed before Claude starts working on tasks from Slack. Locally I have a workspace setup script. Where does that go in Claude Tag?**

It depends on whom the setup is for. For tooling the whole channel needs, an admin sets a setup script on the environment that the Slack channel's sessions run on. Whatever that script installs is already in place when each Claude Tag session in the channel starts. For setup that belongs to just one repository, write install steps in that repository's `CLAUDE.md` instead. That file loads after Claude clones the repository, which happens when your message names a repository an admin granted to the channel. The script on your own machine isn't used, because the sandbox can't read it.